**Q: To line up my own agent's bill with Anthropic's agentic-coding benchmark costs, I need to know how caching was counted. Were the advisor calls cached too?**

Advisor calls were not cached. Anthropic's internal 370-task agentic-coding benchmark prices runs the way a customer's organization is metered, all at list prices, and it treats two kinds of request differently:

- **Agent-loop requests:** the prior prompt counts as a cache read, and the new tokens count as a 5-minute cache write, taken from the runs' own usage records.
- **Advisor calls** (consultations that the working model makes to a second model): these use no cache, so each is priced from its recorded tokens.

The reported totals are per attempt. Cache read prices differ by model, so apply the list price of the specific Claude model you're comparing.